Setup of the Microsoft 365 connector for Claude is split between two roles, and one person can hold both. In Claude, on Team and Enterprise plans, an Owner or Primary Owner adds the connector and limits its tools. In Microsoft Entra, on every Claude plan, a Global Administrator approves the connector for the tenant, meaning the organization in Microsoft Entra.